Last month a nightly data import at Carlos's company broke without anyone noticing, because an error was swallowed and nothing useful reached the logs. Now he is reviewing a new module and wants to catch that kind of problem before it ships. The PR Review Toolkit plugin, listed in the Claude plugin marketplace, includes an agent named Silent Failure Hunter that detects hidden error handling issues and inadequate logging. Carlos can start silent failure detection with a prompt like:

```
Review the error handling in this module
```

Agents in PR Review Toolkit respond to what the user requests, so asking about error handling brings in Silent Failure Hunter, which looks for errors handled out of sight and places where logging falls short.